**Assembling a thinking block from a stream**

When the Claude Messages API streams a thinking block, its text comes in increments instead of as one finished string. A client builds the complete `thinking` value by joining the pieces in the order they arrive, appending each new one rather than replacing what came before. Each piece is the `thinking` string of a delta inside a `content_block_delta` event, and that delta's type is `thinking_delta`.